A full-stack developer wants to let users download a file the analyst produced, and his first idea is a simple endpoint that takes only a file id. The CLAUDE.md of the assistant-ui × Claude Managed Agents quickstart rules that out: "Don't add a session-less file route."

In this Next.js app, each conversation is a Managed Agents session, and the routes for a session live under `app/api/sessions/[id]/`. Every one of those routes must pass the session id through `ownedSession()`, defined in `lib/owned-session.ts`, before touching the API. File downloads carry one more check, that the file belongs to that session.

So he places the download under the session's path, calls `ownedSession()` on the id first, confirms the file is that session's, and only then fetches it.